**What kind of block carries an uploaded PDF in a Claude message?**

*Experienced Java dev, first week on the Claude API. The Files API upload works. Which param type represents the PDF in a message, and is there any gotcha?*

Use `DocumentBlockParam`, from `com.anthropic.models.messages`. Build it with `.fileSource(...)` and pass the ID from the `FileMetadata` that the upload returned:

```java
FileMetadata meta = client.files().upload(
    FileUploadParams.builder()
        .file(Paths.get("/path/to/doc.pdf"))
        .build());

DocumentBlockParam doc = DocumentBlockParam.builder()
    .fileSource(meta.id())
    .build();
```

The gotcha is expiry. A file can be uploaded with a limited lifetime, and a message that references an expired file fails. If you reuse IDs over time, keep track of which uploads have an expiry. This code sends no beta header, because the Files API is out of beta; that needs Claude Java SDK 2.56.0 or later.